**Q: I think Saga keeps a separate database file for each project instead of one shared store. Do I have that right, and what is the file called?**

You have it right. Saga — Project Tracker for AI Agents, a plugin in the Claude marketplace, keeps its data in a SQLite file named `.tracker.db`, and there is one such file per project. The file is self-contained. If you track two projects with Saga, each has its own `.tracker.db`, which matches the listing's description of the plugin as "per-project scoped." The listing also says this storage approach needs "zero setup," a claim it makes alongside the description of the SQLite file.